Sending a Claude API request to `https://example.com` with a 42-second timeout, without altering an existing `AnthropicClient`, takes one chained call in C#. The new values are written in a `with` expression, `options with { ... }`, inside a lambda. That lambda is the argument to `WithOptions` in the Anthropic C# SDK, and `.Messages.Create` follows it with a `MessageCreateParams` object.

```csharp
var message = await client
    .WithOptions(options => options with { BaseUrl = "https://example.com", Timeout = TimeSpan.FromSeconds(42) })
    .Messages.Create(parameters);
```